**`the user declined the request` is ambiguous**

`the user declined the request` is an `error_description` that accompanies `access_denied` in Claude Platform OAuth linked billing (beta). The text doesn't prove a refusal. It is the same whether the person clicked **Cancel**, the approval page had no organization to offer, or the app's own setup blocked linking. Check the app first: its **Who can link** setting and, if it isn't live, its **Test users** list. Otherwise, tell the person that linking didn't complete, and ask them to check the Claude account they signed in with and their role in the organization they want to link.